**`serviceAccounts.workspaces.remove` (Anthropic TypeScript SDK, beta)**

`client.beta.organization.serviceAccounts.workspaces.remove` removes a workspace from a service account's memberships. This beta method sends DELETE /v1/organizations/service_accounts/{service_account_id}/workspaces/{workspace_id} and returns a `WorkspaceRemoveResponse`. It takes `workspaceID` first and a parameters object second. By contrast, `list` and `add` on the same resource take `serviceAccountID` in the first position.

```ts
client.beta.organization.serviceAccounts.workspaces.remove(workspaceID, { ...params });
client.beta.organization.serviceAccounts.workspaces.list(serviceAccountID, { ...params });
```